`Mcp-Session-Id` is the header that holds a server-assigned session id on a legacy Model Context Protocol connection over Streamable HTTP. Legacy means the era before the 2026-07-28 revision. Such a connection may carry the id, though it is not guaranteed to have one. The client tears the session down by sending an HTTP `DELETE` to the server. Modern (2026-07-28) connections are sessionless and have no session id to tear down.